**Keeping chat widgets and stored data talking over one connection**

Priya is adding live charts to her copy of the TypeScript email agent demo from the `anthropics/claude-agent-sdk-demos` repository. She needs to know which messages the browser and server should exchange so that charts appear, refresh and send clicks back.

The demo's UI State and Components Specification answers this by extending the WebSocket protocol with three message types. It is an undated design spec, not a record of shipped behavior. In it, UI state means persistent structured data, and components are React components that render that data in the chat.

The server sends two new messages to clients:

- `ui_state_update` reports that a state instance was created or updated.
- `component_instance` tells the client to render a registered component.

The client sends one new message to the server, `component_action`, when a component triggers an action.